**Questions about edge cases in Claude Code managed settings**

*Our server-managed settings exist, yet Claude Code selected the MDM policy. How?*
Under the default `managedSourcesBehavior` of `"first-wins"`, Claude Code looks first at the top-ranked source with a policy key (any key except `managedSourcesBehavior` and `wslInheritsWindowsSettings`). It can move down the ranking if that source's policy keys are all invalid or `{}`, or if server-managed settings contain nothing but unrecognized keys.

*Does setting `ANTHROPIC_BASE_URL` affect policy?*
It can. With that variable or a provider set, Claude Code may skip remote settings, so check the fetch outcome on a machine.

*Is a skipped source ignored completely?*
No. Cross-source keys, including the sandbox locks, `forceRemoteSettingsRefresh`, and the per-variable `env` merge, are read from each admin source under both `"first-wins"` and `"merge"`. The admin sources are remote settings, MDM or OS-level policy, and managed settings files. The HKCU registry is not among them.

*If our admin policy is broken, does the user's HKCU value take over?*
Not while an admin document is present. Presence covers a document that sets a policy key to anything but `null`, even a value Claude Code can't read. It also covers an existing but unreadable managed settings file or `managed-settings.d` directory, an HKLM value too large to read, and, outside WSL, an HKLM value to which Windows denies access.

*Can a WSL user edit `/etc/claude-code`?*
Yes. On WSL that directory is user-writable, just as HKCU is. The setting tied to when Windows managed documents rank above it is `wslInheritsWindowsSettings`.